Tailing, in Claude Managed Agents, means following a session's live events over its server-sent events (SSE) stream. A Java client that rejoins a session already in progress adds one step before it tails: it lists the session's past events and records their IDs. That record is the dedupe set. While reading the live stream, the client checks each event against the set and skips any event that it has seen. In the Anthropic Java SDK, the history comes from the beta call `client.beta().sessions().events().list(session.id())` and the live events come from `client.beta().sessions().events().streamStreaming(session.id())`.